A support team that has resolved an issue, keeps answering a common question, or has documented a workaround can turn that material into a knowledge base article ready for publishing. The content should be easy to find through search and usable for self-service. In Anthropic's anthropics/knowledge-work-plugins repository on GitHub, the customer-support plugin handles this drafting job with its `/kb-article` skill.